**Briefing: SandboxAQ's models and the seven tools in its Claude plugin**

**Subject.** This briefing covers the SandboxAQ plugin in the Claude marketplace, the models behind it and the tools that it lists.

**The models.** SandboxAQ calls its models Large Quantitative Models, shortened to LQMs. The company's marketplace listing says that they "combine physics-based simulation with machine learning to accelerate drug discovery and materials innovation." That sentence names two methods, simulation grounded in physics and machine learning, and two areas of application, the discovery of drugs and innovation in materials.

**The means of access.** The plugin puts the LQMs within reach of large language models, so that, by the listing's account, a researcher can use natural language to access frontier scientific AI.

**The tools.** In the order that the listing gives them, the plugin's seven tools are:

1. AQCat
2. AqpotencyPotency
3. AqpotencyScreen
4. AqpotencyScan
5. AqpotencySelectivity
6. Check Job Status
7. Check Job Results

**Naming details.** AQCat is written with a capital A, Q and C, whereas the four Aqpotency tools use a lowercase q and add a capitalized suffix: Potency, Screen, Scan or Selectivity. Check Job Status and Check Job Results are the only two SandboxAQ tool names written as separate words.